**Q: Can one parser handle both channel and workspace objects from the Claude Tag API, or are the shapes totally different?**

One parser can cover most of it, because the two objects have the same fields. In the Claude Tag API (beta, Claude Enterprise organizations only), a Slack channel object holds its IDs, its settings and their sources, and when it was set up and last changed. A workspace object carries those fields too.

Two things differ in the JSON:

| Object | `type` | Contents of `slack` |
| --- | --- | --- |
| Channel | `slack_channel` | `workspace_id` and `channel_id` |
| Workspace | `slack_workspace` | `workspace_id` only |

The values under `slack` are Slack's own IDs. Branch on `type`, and don't expect `channel_id` on a workspace.